**Fetching a tunnel's connector token from the shell**

To get the connector token that runs a tunnel from a command line, send the Claude API a POST request with no body, using the tunnel's ID in `$TUNNEL_ID` and an API key in `$ANTHROPIC_API_KEY`:

```bash
curl https://api.anthropic.com/v1/tunnels/$TUNNEL_ID/reveal_token \
    -X POST \
    -H 'Content-Length: 0' \
    -H 'anthropic-version: 2026-10-21' \
    -H 'anthropic-beta: mcp-tunnels-2026-06-22' \
    -H "Authorization: Bearer $ANTHROPIC_API_KEY"
```

Treat the token that comes back as a credential. This curl command calls Reveal Tunnel Token in the Tunnels API, a research preview that requires the `anthropic-beta` header shown and can change with no deprecation period.